**Q: Do options like `cache_control` work the same way on the computer use tool as on my own Claude API tools?**

The placement differs. A single tool definition can carry optional properties that include `cache_control`, `strict`, `defer_loading` and `allowed_callers`, all on that one definition.

Computer use and browser use are client toolsets: one entry in `tools`, without a `name`, that declares a fixed set of member tools. That structure has two levels. The toolset entry itself accepts `cache_control` and `allowed_callers`. `defer_loading` belongs to the lower level and is set for each member tool individually.